The two project endpoints of the Claude Enterprise Analytics API, `/v1/organizations/analytics/projects` for the new projects experience and `/v1/organizations/analytics/apps/chat/projects` for classic projects, share no project ID. Call both to cover all project usage. Classic figures exclude usage in the new experience and can drop as users adopt it. Upgrading a classic project archives it, keeps its chats there, and creates a new project with its own `chan_` ID. The upgraded project can then appear on both endpoints under two IDs, and no field links them.